**Search, filter and sort controls for the plugin Inventory table**

The controls above the plugin Inventory table in Claude Organization settings (Team and Enterprise) narrow the list. Search by name finds an item by its name. Source shows items from the organization's marketplaces, from Anthropic or from members. Audience filters by who can use an item. Add filter offers Author for one person's items and, on the Inventory tab, also Type for only skills or only plugins. Sort orders rows by Newest, Name A–Z or Most users.